Claude Platform on AWS is operated by Anthropic, which uses AWS infrastructure to process API requests, run model inference and store workspace content. That content includes prompts, outputs, files, Skills and batches. An exception covers workspaces created before September 18, 2026, 00:00 UTC: for those, Anthropic might process requests, store data and run inference outside AWS. Subservices might change without notice in either case.